**We just got the Compliance API turned on. What's a sensible minimum for monitoring our Claude Enterprise MCP tunnel with it?**

Set alerts on five activities:

- `tunnel_certificate_added` and `tunnel_certificate_revoked`, for a certificate authority (CA) being added or revoked
- `tunnel_token_minted` and `tunnel_token_revoked`, for a token of either kind (connect or setup) being created or revoked
- `tunnel_archived`, for a tunnel being archived

Alerts are only part of the minimum and shouldn't be your sole control. Check the tunnel's CAs directly as well, once after setup and then on a schedule. To do that, print the CA fingerprint of each install, compare the fingerprints with **Certificates** on the tunnel's page, and resolve with an Owner any CA that nobody can account for.